**An error result was posted, yet the tool finished its job. How?**

*Our Python SDK worker runs a slow export function decorated with `@beta_tool`. I stopped the self-hosted Claude Managed Agents session, the call got an error result, and the export file still appeared later.*

That matches how the beta Python SDK worker handles a stop. A tool defined with `@beta_tool` is a synchronous custom tool, and the worker can't cancel it. After detecting the stop, the worker waits up to 150 seconds in total for such calls to finish. For any call still unfinished at that point, it posts an error result and leaves the tool running.

So the error result tells you that the call outlasted the wait. It doesn't mean that your export function was halted.